Dmitri uses Claude Code to summarize two hundred modules of a legacy codebase, with the work split among many agents in one run. His machine sits nearly idle, because each agent is mostly waiting on the model. He has started splitting the job by hand to get more done at once.

His job is an inference-bound fan-out: a task spread across many agents, limited by model responses. Claude Code's Workflow tool limits how many agents run concurrently in each run, and version 2.1.269 (September 11, 2026) added the `CLAUDE_CODE_WORKFLOW_MAX_CONCURRENT_AGENTS` environment variable to raise that per-run limit. It accepts values from 1 to 256.

Dmitri picks a number in that range and sets it in his shell before starting Claude Code:

```
export CLAUDE_CODE_WORKFLOW_MAX_CONCURRENT_AGENTS=32
```

The value 32 is his own choice, and 256 is the highest allowed.